**With `group_by[]=description` gone, do I need several calls to rebuild the same cost breakdown?**

One call is enough. The beta Usage and Cost Analytics API has no `description` grouping and no `description` string, both of which belonged to the legacy cost report. Seven structured dimensions replace them, and all seven fit in a single request, since `cost_type` and `token_type` don't count toward the five-dimension limit. In Python:

```python
import anthropic

client = anthropic.Anthropic()

rows = client.beta.organization.analytics.cost.list(
    starting_at="2026-09-01T00:00:00Z",
    ending_at="2026-10-01T00:00:00Z",
    group_by=[
        "model", "cost_type", "token_type", "context_window",
        "service_tier", "inference_geo", "speed",
    ],
    limit=1000,
)
```

Use any subset you like. Each value arrives as its own field under `row.group`, such as `row.group.cost_type`.